Logs at a genomics startup show a pattern: nearly every time the lab assistant reports that a long sequence alignment job has finished, the request fails and the code uploads the whole conversation again.

The assistant uses message threads, the Messages API beta (header `message-threads-2026-08-12`) in which the `thread` field keeps a conversation on the server briefly. The alignment jobs are async tool calls, which finish later and deliver their outcome as a late result. A thread expires 5 minutes after its last request, so long jobs tend to outlast it, and each such late result costs a 404 followed by a replay of the full history.

When that would happen to most late results, send the conversation without `thread`. Each request to `POST /v1/messages` then carries the full `messages`, `system` and `tools`, and no thread exists to expire during a job.